**Questions and Answers: How Quickly Can a Team Launch on Claude Managed Agents?**

*What is the product?*
Claude Managed Agents is Anthropic's set of composable APIs for production-grade agents. Users define the task, the tools, and the guardrails, and Anthropic runs the agent and handles the agentic loop underneath.

*What launch times have customers seen?*
Anthropic cites Rakuten, which shipped specialist agents across product, sales, marketing, and finance on the service, with each going live within about a week.

*Does it take a large team?*
In Sentry's case, according to Anthropic, it took a single engineer. That engineer paired Sentry's Seer debugging agent with a Claude agent that writes the patch and opens the PR, and the build took weeks instead of months.

*Where does a new team begin?*
There are two places: Claude Code, or the Claude Developer Console at platform.claude.com. The Console's quickstart accepts either an agent template or a plain-language description of the agent. Anthropic says the result is a production-ready agent that can be secured and deployed in minutes.

*What help exists inside Claude Code?*
The `/claude-api` skill comes with it by default and gives Claude detailed, current reference material for building on Managed Agents. Anthropic highly recommends it as the source of best practices for setting up an application.

*Is there a guided setup?*
Yes. This command begins an interview-driven walkthrough for creating a new Managed Agent from scratch:

```
/claude-api managed-agents-onboard
```